A campsite booking service asks Claude whether a guest review breaks its rules, then searches the prose reply for words like "unsafe". The developer also trims stray backticks by hand.

Anthropic's definition-based moderation example for the Claude API avoids both chores by dictating the reply's shape. Its prompt demands ONLY a JSON object and forbids markdown formatting and code fences. Three fields are requested: `violation`, a Boolean for whether the message should be moderated; `categories`, the list of violated categories; and `explanation`, present only when there is a violation.

The Python code takes `response`, the result of `client.messages.create`, picks the first content block whose type is `"text"`, and parses it:

```python
text_block = next(block for block in response.content if block.type == "text")
assessment = json.loads(text_block.text)

contains_violation = assessment["violation"]
```

The campsite service can then branch on `contains_violation` directly.